**The uniform-type rule for `tool_result` arrays**

A `tool_result` block returns a custom tool's output to Claude through its `content` array. Once that array includes one `search_result` block (citable text with a source and title), the Claude API requires every other block in the array to be a `search_result` as well. Any other block type next to it causes a validation error. The following shape is invalid because of its second block:

```json
{
  "type": "tool_result",
  "tool_use_id": "toolu_01A09q90qw90lq917835lq9",
  "content": [
    {
      "type": "search_result",
      "source": "https://docs.company.com/pricing",
      "title": "Pricing Plans",
      "content": [{ "type": "text", "text": "The Starter plan costs $10 per user per month." }],
      "citations": { "enabled": true }
    },
    { "type": "text", "text": "Found 1 match." }
  ]
}
```